Which file, and mounted where: those are the two things a file resource can tell a Managed Agents session. The first is the ID of a file you have uploaded, and the second is a path such as `/data.csv`. Developers on the Anthropic Java SDK set them with `.fileId(...)` and `.mountPath(...)` respectively, both on the beta class `BetaManagedAgentsFileResourceParams`, whose package is `com.anthropic.models.beta.sessions`.

```java
BetaManagedAgentsFileResourceParams.builder()
    .fileId(file.id())       // the uploaded file
    .mountPath("/data.csv")  // where it is mounted
    .build()
```